`ProcessingStatus` on a batch shows whether Claude's Message Batches API has finished with it. In the Go SDK, the batch is done when this field equals `anthropic.MessageBatchProcessingStatusEnded`. Before that point, a loop can report `batch.RequestCounts.Processing`, sleep for 60 seconds and refresh the batch with `Get`.

```go
for batch.ProcessingStatus != anthropic.MessageBatchProcessingStatusEnded {
    fmt.Println("processing:", batch.RequestCounts.Processing)
    time.Sleep(60 * time.Second)
    batch, err = client.Messages.Batches.Get(ctx, batch.ID, anthropic.MessageBatchGetParams{})
    if err != nil {
        log.Fatal(err)
    }
}
```